If you want a Claude artifact to save entries, or to read from tools you have connected to Claude, like a drive or calendar, check your plan first. The Free plan lets you ask for artifacts but does not include either ability. Saving entries and connecting an artifact to your tools both need a paid Claude plan: Pro, Max, Ultra, Team or Enterprise.